A hobbyist built a word game as a Claude Code mod. In a real session the game picks its secret word at startup, but in his automated test the word is still the empty string that the variable was declared with.

Nothing is broken in the game. In a mod test run with `claude plugin test`, the `session.start` event doesn't run by itself. Each test begins with the mod's module freshly loaded and none of its hooks (the functions that handle Claude Code's events) called, so module-level variables hold their initial values. When a hook depends on what `session.start` sets up, the test has to fire that event first through `$`, the test's stand-in for Claude Code, after registering a stub that answers it:

```typescript
on('session.start', () => ({ cwd: '/work' }))
await $.session.start({ surface: 'terminal', isInteractive: true, cwd: '/work' })
```

If his startup hook also calls `$.command.register`, that call needs its own stub.